**Thirty seconds versus two minutes**

Thirty seconds of work can stretch to two minutes when data is fetched serially from the four or five systems a report often involves. To avoid that wait, Claude issues all its data calls together in a single batch. If a call fails, the failure is noted internally and reported later in the appendix, so the owner is not interrupted partway through. Anthropic's Small Business plugin sets this out in its report-builder skill under the name parallel-pull rule.